RAG mode expands the capacity of a Claude project's knowledge base, the space where uploaded documents, text files and code snippets are kept for use in the project's chats. Claude enables RAG mode automatically when the project knowledge approaches the context window limit. This behavior applies to users on a paid Claude plan.